A café owner gets a monthly summary from her dairy supplier that lists a charge she has no invoice for. Typing that line into the books as a bill would be quick, and she asks Claude to do it.

The ap-processor skill in Anthropic's small-business plugin rules this out. That summary is a vendor statement, and the skill says statements "are for finding gaps, not for creating entries." Its instruction to Claude is: "Never create a bill from a statement line."

The reason lies in what the line lacks. It has no invoice detail, no line items and no tax breakdown, so entering it produces an entry that nobody can audit later. The statement has still been useful, since it exposed a gap. For an item that is on the statement but not in the books, the skill's step is to ask the vendor for a copy of the bill.